The gl-recon skill belongs to the Fund Admin plugin for Claude and reconciles the general ledger (GL) to the subledger for a trade date or a period. Matching happens at the position or transaction level. The skill surfaces breaks, which are items that do not agree between the two ledgers, and classifies each one by its likely cause. It is intended for daily or month-end reconciliation.